**I want to pass AWS access keys explicitly for our Claude Platform on AWS upstream. How, and does the Claude apps gateway handle a session token?**

Set `auth.aws_access_key_id` and `auth.aws_secret_access_key` on the `anthropicAws` upstream in `gateway.yaml` to supply explicit SigV4 signing credentials:

```yaml
upstreams:
  - provider: anthropicAws
    region: us-east-1
    workspace_id: wrkspc_...
    auth:
      aws_access_key_id: ${AWS_ACCESS_KEY_ID}
      aws_secret_access_key: ${AWS_SECRET_ACCESS_KEY}
```

The two keys must come as a pair: setting one without the other fails at boot. A session token is accepted alongside them as `auth.aws_session_token`. If `auth.api_key` is also set, the API key takes precedence over these credentials. The `anthropicAws` provider needs Claude Code v2.1.198 or later.